**Before shipping a new feature on a legacy Claude model**

A team about to build a feature on Claude Opus 5.5 notices that the model is labeled legacy, even though it remains available. Two things decide whether building on it makes sense: whether the model is still supported, and what commitment Anthropic has made about retiring it. Both answers live in the Claude Platform docs on the Model deprecations page. Its address is https://platform.claude.com/docs/en/about-claude/model-deprecations, and it records lifecycle status together with retirement commitments.